Lena opened a Claude Code session by pasting an enormous specification as her first message, then worked through it for hours. The session eventually hit "Prompt is too long", and she worries that the recovery will drop the very document the whole session rests on.

Claude Code 2.1.281 improved recovery for this case. In sessions dominated by one very large first prompt, that prompt used to be left out of the summary. It is now summarized on its own instead. For Lena, the specification she pasted gets its own summary during "Prompt is too long" recovery rather than being omitted. The change concerns sessions in which a single very large first prompt takes up most of the session, as hers does.